Weeks after a hackathon, the author of a board-game rules helper notices that the agent's test conversations still exist. He had expected them to disappear once each run ended. This is how Claude Managed Agents (beta) works: a session is a stateful resource, and its transcript persists until you delete it. Clearing out the hackathon leftovers is therefore a step that he has to take himself, and a cleanup routine belongs in the app if he wants old transcripts gone.

The same design bears on zero data retention (ZDR). Managed Agents is not eligible for ZDR. One exception exists, for self-hosted Managed Agents under Legacy ZDR. His helper runs in a `cloud` environment on Anthropic-managed infrastructure and is not self-hosted, so the exception does not cover it.